**Sidecar files come first, placeholders last**

A sidecar file holds an image or binary payload outside the text of an eval trace for a Claude-powered app, one file per payload. It exists because raw base64 or binary blobs bloat a trace and render as noise. A bare placeholder such as `<[binary: 12kB]>` is the fallback, reserved for a payload that genuinely isn't worth keeping.